**Q: Does a 401 on a flagged message mean my token needs more permissions? I was about to ask our admin for a bigger role.**

A role change isn't the fix here. When a Safety Cases API message read (a request to read a flagged message) returns 401, the credential itself is invalid, expired, or revoked, and you need a new one.

On Claude Platform, the credential to replace is your access token for flagged messages. Once you have the new token, look at `ANTHROPIC_AUTH_TOKEN`, and if an old token is still sitting there, clear it:

```bash
unset ANTHROPIC_AUTH_TOKEN
```

Scope and role are what you check on Claude Platform for a 403: the token needs `flagged_messages:read`, and its user or service account needs the admin role.